# Questions and answers: files and mail in Claude's Microsoft 365 connector

*Can Claude open a spreadsheet saved in an old Office format?*
Yes. The connector reads Excel, Word, and PowerPoint files, and the older `.xls`, `.doc`, and `.ppt` formats count. It also handles PDF and plain text files such as `.csv`, `.json`, and `.txt`.

*Where can those files be stored?*
Claude reads them from your OneDrive. SharePoint is also covered if you connected a work or school account.

*My meeting notes are in OneNote. Will Claude read them?*
Not directly, because OneNote is unsupported. On a work or school account a notebook can turn up in search, but an attempt to read it returns "mime type 'application/msonenote' is not allowed". Export the relevant pages or sections as Word or PDF files into the same library, since Claude reads both formats.

*Does archiving an email hide it from Claude?*
That depends on which archive holds it. The Archive folder sits inside your primary Outlook mailbox, and Claude can search every folder there. The Online Archive (In-Place Archive) is a different mailbox and is left out, so anything a retention policy moved into it is absent from results.

*How do I get Claude to work with a message in the Online Archive?*
Either return the message to a folder in your primary mailbox, or open it in Outlook and paste its content into your chat.

*Can Claude email a file it found in OneDrive as an attachment?*
No. Claude can't add attachments to drafts it creates. It also can't forward a message with attachments or send a draft that has them. Do that forwarding or sending from Outlook.